**How to trace a tool's settings in `anthropic_beta_agent`**

The `anthropic_beta_agent` data source of the Anthropic Terraform provider (public beta) retrieves a Claude Managed Agents agent. These steps follow its read-only schema from the top-level `tools` attribute down to the permission policy of the `bash` tool.

1. Start at `tools`. This list has three nested variants, which are `agent_toolset_20260401`, `custom` and `mcp_toolset`. The settings for `bash` are under the first of them.

2. Open `tools.agent_toolset_20260401`, which has two attributes. One is `configs`, an Attributes List. The other is `default_config`, of type Attributes, which holds the resolved default configuration for agent tools.

3. Go into `configs` and find the tool by name. Eight tools have nested attributes there: `bash`, `edit`, `glob`, `grep`, `read`, `web_fetch`, `web_search` and `write`.

4. Read the tool's two attributes. For `bash` they are `enabled`, a Boolean, and `permission_policy`, the permission policy for tool execution. The `edit` and `glob` entries expose the same pair.

5. Look inside `permission_policy`. For `bash`, `edit` and `glob` it offers three nested options, named `always_allow`, `always_ask` and `auto`.

Written in the schema's own notation, the route passes through these paths:

```
tools
tools.agent_toolset_20260401
tools.agent_toolset_20260401.configs
tools.agent_toolset_20260401.configs.bash
tools.agent_toolset_20260401.configs.bash.permission_policy
```

Replacing `bash` with `edit` or `glob` in the last two lines gives the matching paths for those tools. Every attribute on this route is read-only.